**We add and remove tools mid-conversation in our Messages API app. I thought only message edits could affect Claude's `thinking` blocks. Is swapping tools harmless?**

Not under preserved thinking. That rule keeps a `thinking` block valid only as long as everything ahead of it is unchanged, which means the `system` prompt, the `tools`, and the earlier messages. Changing the tool list is an edit to that history like any other.

To locate and repair such edits, open the repository that builds your requests in Claude Code and run this `claude-api` skill subcommand:

```text
/claude-api preserved-thinking-migration
```

It starts by checking whether your integration is affected. Its test requests are real Messages API calls billed at the model's normal rates, so it states the cost and waits for your approval.